When a new trademark is proposed, or someone asks whether a mark is available, a first-pass review can be run in Claude through the IP Legal marketplace plugin. The review combines a knockout check with a check for similar marks. What comes back is a list of flags rather than a clearance opinion. Within IP Legal, the skill that does this first-pass work is called `clearance`.